`ai-tool-handoff`, the skill in Anthropic's corporate-legal plugin (`claude-for-legal` repository) that routes clause extraction to Luminance or Kira, names three kinds of work that should not be handed off. The first is bespoke or heavily negotiated documents. The second is side letters and amendments, which the skill calls context-dependent, noting that tools miss their interaction with the main agreement. The third is anything where the question is "what does this mean for the deal" and not "does this clause exist".